**Q: I've run closes for years and I'm comparing calendars. In the close-management skill from Anthropic's finance plugin, tax provision and draft statements both land on day four, correct?**

Correct. The checklist in the close-management skill, in Anthropic's knowledge-work-plugins repository, counts from T+1, the first business day after month-end, and assigns six tasks to Close Day 4 (T+4):

- Post tax provision entries for income tax, sales tax and property tax.
- Complete the equity roll-forward (stock compensation, treasury stock).
- Finalize all journal entries, which the checklist labels the soft close.
- Generate draft financial statements: P&L, balance sheet and cash flow.
- Perform detailed flux (variance) analysis and prepare variance explanations.
- Hold management review of the financial statements and key metrics.